**`/model fable` as a first step before a Fable advisor in Claude Code**

`/model fable` is the Claude Code command that lets you accept the usage-credits consent, if your account requires it. On such an account, run it before choosing Fable as the model that answers the server-side advisor tool. Until the consent is accepted, selecting Fable in the `/advisor` picker saves nothing to the `advisorModel` setting, and Claude Code tells you to run `/model fable` first. Fable as advisor also requires Fable access. The advisor is deprecated and turns off starting in January 2027.